**A trick that worked on two calls and failed on the third**

A genealogy site transcribes old letters with Claude using message batches. Its developer has added an undocumented value to a few SDK calls and confirmed in a traffic capture that it was sent. On the call that fetches one batch, the value never leaves the machine, and nothing reports a problem.

The Anthropic TypeScript SDK usually places extra parameters in the query of a `GET` request or the body of a `POST` request. Two cases are exceptions, where they are discarded silently: `DELETE` requests, and methods that have no query or body parameters of their own. `client.messages.batches.retrieve()` is one of the latter.

For such calls, use the `query` or `body` request option in the last argument:

```typescript
await client.messages.batches.retrieve(id, {}, { query: { baz: "value" } });
```

Both options replace instead of merging: `query` replaces the method's query parameters, and `body` the whole body.